Searching ANJU for a Singapore home to buy or rent, and helping the user choose among HDB flats, condos, executive condos and landed houses, is the job of a component called `anju-property-search`. The connection to anjuspace.com is handled by a second component, Anju. These two are what the Claude marketplace lists as included in the ANJU Singapore Property Search plugin.